"My father has 30 years of craft, has restored UNESCO-listed churches, but is still invisible to the Chilean system, like hundreds of thousands of other tradespeople," said Benjamin Torralbo of Juan Rodrigo Torralbo, a certified Maestro Mayor carpenter in Chiloé, Chile. He added that people needing home repairs don't know what is wrong, what it costs, who to call, or whether they are charged fairly. Benjamin, 20 and new to programming, addressed both sides with a home repair diagnostics web app that took the "Keep Thinking" Prize at the Built with Opus 4.7 Claude Code hackathon: MaestrIA.